A 400 error can appear in a Claude API conversation that contains thinking blocks right after the beta advisor tool's setup is altered, provided the executor (the model handling the request) runs the prefix check. The cause is that earlier thinking blocks become invalid once the tool list changes. Swapping the advisor `model`, adjusting `max_uses` or `max_tokens`, changing `caching`, or taking the advisor tool out altogether all have this effect, because each is an edit to `tools`.